**Q: Is any traffic or any kind of company shut out of Enterprise Frontier Safeguards on Google Cloud?**

Two restrictions apply to Enterprise Frontier Safeguards (EFS) on Claude models on Google Cloud (Google managed), which is in beta.

The first concerns the traffic. Keep anything that includes protected health information (PHI) out of EFS. A Business Associate Agreement (BAA) signed with your cloud provider doesn't create an exception, so PHI stays out with or without one.

The second concerns the organization. When your company has a BAA with Anthropic, EFS isn't currently available to your organization on this platform at all. Check both points before you link any Google Cloud project, because you can't unlink a project yourself.